`.file(InputStream)` and `.file(byte[])` are alternatives to passing a path when building `FileUploadParams` for the Claude Files API in the Anthropic Java SDK. The path form uses `java.nio.file.Paths.get(...)`. Whichever form is chosen, the built parameters go to `client.files().upload(...)`, which needs no beta header on SDK 2.56.0 or later. Here `pdfBytes` is a `byte[]` that the application already holds.

```java
FileMetadata meta = client.files().upload(
    FileUploadParams.builder()
        .file(pdfBytes)
        .build());
```